**`"drop_block"` for the deliberate-failure run**

`"drop_block"` is the `prefix_mismatch_behavior` value to use when proving that a prefix check test can fail, because the Claude API then lists every invalid thinking block instead of stopping at the first. Through your own code, send it with the beta header `thinking-binding-controls-2026-08-01` on each request of a session, to a model with preserved thinking such as `claude-opus-5-5`. Change something on purpose, for example by adding a `system` prompt on the third request only. Then check that `input_transformations` lists the thinking blocks located after the change.

```json
{"thinking": {"type": "adaptive", "block_binding": {"prefix_mismatch_behavior": "drop_block"}}}
```